**Typical off-limits entries**

Off-limits entries are parts of a Claude app's prompt or code that the `/claude-api hillclimb` loop must leave alone while it edits the app to move an eval metric. Three common ones are a compliance disclaimer, a tone requirement, and a tool that is contractually required. The list is worth collecting even when the user grants an open "whatever moves it" scope, because there is almost always something that belongs on it.